`block_binding` is the Claude API object that holds `prefix_mismatch_behavior`, the setting for thinking blocks whose preceding content changed after Claude produced them. In a Message Batches request, `block_binding` goes in the individual item's `params.thinking`. The setting is for models with preserved thinking and uses the beta header `anthropic-beta: thinking-binding-controls-2026-08-01`. This JSON fragment of one item shows the nesting, with its other fields omitted:

```json
{
  "params": {
    "thinking": {
      "type": "adaptive",
      "block_binding": {
        "prefix_mismatch_behavior": "drop_block"
      }
    }
  }
}
```